Adding a second CAD connector should not force the plugin's skills to be rewritten. To make that possible, the Claude for Manufacturing plugin (in anthropics/claude-plugins-official) has its downstream skills target a backend-neutral list of operations, called the adapter surface, so they need not know which CAD tool sits underneath. At present that tool is Fusion and nothing else. The document that sets out this rule and defines the surface is `cad-adapter.md`.